To find out what happened behind an answer, a genealogy research app appends "and tell me which searches you ran" to every prompt. The Go developer would rather log the real calls than read a summary in the reply.

Web search and code execution are server-executed tools on the Claude API, and the response records each invocation as a content block. In the Anthropic Go SDK, add an `anthropic.ServerToolUseBlock` case to the type switch over `response.Content`. Inside it, `b.Name` says which server tool Claude invoked, and `b.JSON.Input.Raw()` gives the input as a raw JSON string.

```go
for _, block := range response.Content {
    switch b := block.AsAny().(type) {
    case anthropic.ServerToolUseBlock:
        fmt.Println("tool:", b.Name, "input:", b.JSON.Input.Raw())
    }
}
```

The same switch can hold further cases for the result blocks, so calls and outcomes are logged in one pass.